A business student writing about mobile banking in Africa wants an example of a very large bank whose customers have mostly stopped visiting branches, along with a sense of how many people it takes to keep the phone app alive. Capitec fits. Anthropic's customer case study on its use of Claude describes Capitec as one of South Africa's largest banks by client volume, serving over 26 million clients. Just over half of them do nearly all of their banking through the Capitec app rather than in a branch. The app is kept running by around 150 engineers, who belong to a technology team of about 1,000. Those engineers rebuilt the app on Amazon Web Services (AWS) after years of strain, and the bank has since adopted Claude across the whole business.